Customers of a car-rental company see pickup times that are off by an hour, and nobody knows whether the web client or the server is at fault. The developer plans two agent runs, one per codebase, with findings pasted between them by hand.

A single Claude Managed Agents session can mount both. In the PHP SDK, the `resources` array passed to `$client->beta->sessions->create` holds several `github_repository` entries, so the agent has both codebases in one session. Here each goes at its own `mount_path`. Every entry carries its own `authorization_token` field, and the entries may use the same token value, as they do below.

```php
$resources = [
    [
        'type' => 'github_repository',
        'url' => 'https://github.com/org/frontend',
        'mount_path' => '/workspace/frontend',
        'authorization_token' => 'ghp_your_github_token',
    ],
    [
        'type' => 'github_repository',
        'url' => 'https://github.com/org/backend',
        'mount_path' => '/workspace/backend',
        'authorization_token' => 'ghp_your_github_token',
    ],
];
```